**Q: I assumed you always pass `api_key=` when creating the Anthropic Python client. Isn't that the normal way?**

The argument exists, but it is the exception. The Anthropic Python SDK for the Claude API accepts an explicit key like this:

```python
import anthropic

client = anthropic.Anthropic(api_key="your-api-key")
```

Reserve that form for cases where you must inject one specific key into the client. The default is `anthropic.Anthropic()` with nothing passed, which finds credentials in `ANTHROPIC_API_KEY`, `ANTHROPIC_AUTH_TOKEN`, or an `ant auth login` profile. For local development, prefer that default and don't hardcode a key.